Neither strict tool use nor a restriction on permitted callers can be applied to the entry that brings MCP tools into a Claude API request, since `strict` and `allowed_callers` are both unavailable there. Prompt caching is still possible, because the entry accepts `cache_control`, and deferred loading (`defer_loading`) is described by the MCP toolset configuration. The entry in question is the MCP connector's `mcp_toolset`, a beta server tool enabled by whichever of `mcp-client-2026-11-21`, `mcp-client-2026-09-15` or `mcp-client-2025-11-20` the platform accepts.